Three values pass the example check on a Claude Code slash command's `model` frontmatter field: `sonnet`, `opus` and `haiku`. Anything else produces an "Invalid model" error and exit status 1. The `allowed-tools` field gets a lighter test that reports only its presence:

```bash
if echo "$FRONTMATTER" | grep -q "^allowed-tools:"; then
  echo "✓ allowed-tools field present"
  # Could add more sophisticated validation here
fi
```

Both checks belong to validate-frontmatter.sh, the sample script in testing-strategies.md, which is part of the command-development skill in Anthropic's plugin-dev plugin.